Server records show a deny, yet the request reached Claude anyway. In a Claude Enterprise organization using Inference hooks, shadow mode explains that pattern, because the AI security server keeps returning verdicts there while denies have no blocking effect. Setting **Mode** to **Allow the request** or **Block the request** leaves shadow mode. An Owner or Primary owner can confirm the current state on the Inference hooks settings page, which signals active shadow mode with the badge **Shadow mode — not blocking**.